A `workspace_id` of `null` is how Claude Platform's legacy Usage and Cost API represents the default workspace, the one every organization has, in its reports. That workspace does own a real identifier beginning with `wrkspc_`, but the legacy reports don't display it. For default workspace usage and cost listed under the actual ID, use the Usage and Cost Analytics API.